Revocation, and not expiry, is what frees a credential's slot on a Claude Enterprise MCP tunnel. A tunnel may have 2 certificate authorities (CAs), 20 connect tokens, and 20 setup tokens, and an expired CA certificate or token is still counted as long as it remains unrevoked. Once both CA slots are taken, claude.ai displays "Limit of 2 certificates reached", or setup fails at the limit.